**Worked example: mapping a dashboard project onto the Tiniest Cloud plugin**

Suppose a user wants to build a dashboard in Claude and put it online, and is looking at Tiniest Cloud, a plugin in the Claude marketplace on claude.com. Each question below can be checked against what the plugin's listing claims.

**Does the project type fit?** Dashboards are one of four types that the listing names, together with apps, websites and reports. It says users can build an unlimited number and put them online, free and secure, right from Claude with the Tiniest Cloud connector.

**What does the dashboard come with?** The listing says that sign-in, a database, realtime, push notifications, scheduled jobs and AI are built in, and that the user has no server to set up.

**Which component handles deployment?** That job belongs to tiny, which is for building and deploying apps, websites, dashboards and reports to Tiniest Cloud. By its description, Tiniest Cloud would give the dashboard sign-in, per-user storage, backend functions and an LLM (large language model), and these need no keys or configuration.

**Which component covers appearance?** A separate component, tiny-design, addresses how dashboards built for Tiniest Cloud should look and feel, and it does the same for apps, websites, presentations and forms. Its topics include a direction chosen for the product and its industry, palette and type, layout and balance, and motion.